An auction house's lot-description pipeline exports `ANTHROPIC_WORKSPACE_ID` alongside its federation variables. The Anthropic SDK steps respect it, but a step that uses the `ant` CLI, with no profile, does not.

Under Workload Identity Federation, which trades an identity provider's JWT for a short-lived Claude API token, the token is scoped to the workspace that this variable names, and reaching another workspace takes a new exchange. Without a profile, however, `ant` does not pass the variable into the exchange. The fix is a federation profile, a named configuration file, that sets `workspace_id`. Saved as `<config_dir>/configs/production.json`, it looks like this:

```json
{
  "version": "1.0",
  "authentication": {
    "type": "oidc_federation",
    "federation_rule_id": "fdrl_...",
    "identity_token": {
      "source": "file",
      "path": "/var/run/secrets/anthropic.com/token"
    }
  },
  "organization_id": "<organization UUID>",
  "workspace_id": "wrkspc_..."
}
```

Setting `ANTHROPIC_PROFILE=production` then makes `ant` load it.